A finance manager at a software startup hears that Claude subscribers get a monthly allowance for automated agents. Her company's support agent runs with an API key, and she asks the engineering lead whether the invoice will shrink or the billing setup must change.

Neither will happen. The allowance is the monthly Agent SDK credit, available starting June 15, 2026 to eligible users on Pro, Max, Team, and Enterprise subscription plans. The startup uses the Claude Agent SDK with an API key from Claude Platform, and for API key users the change has no effect. Pay-as-you-go billing continues as before, and the account doesn't receive an Agent SDK monthly credit. She should budget for the support agent the same way she did before that date.